A runbook and a program need different things from a Compliance API error. An operator's runbook can quote text such as "Compliance API is not enabled for this organization", since wording of this kind is stable enough for that use. A program should match on the status code and `error.type`, because those belong to the API contract while the wording might change. The part that may be reworded is the `message` string.